Tired of refreshing credentials, an operator at a ski-resort booking service gave one workload, the itinerary generator, an identity token that lasts eight hours. The server-wide default stayed short; only that workload's SPIRE registration entry carried the longer value. Now the generator cannot authenticate to the Claude API.

The cause is a lifetime check in Workload Identity Federation. Anthropic's token-exchange endpoint refuses any identity token that lives longer than the maximum configured on the federation issuer, the record of the token's issuer registered with Anthropic. That maximum is 1 hour by default. In SPIRE, both `default_jwt_svid_ttl` and any override on a registration entry must stay at or below it, so the operator removes the eight-hour override.

```text
default_jwt_svid_ttl = "5m"
```

Switching vendors would not avoid the limit, because the check covers every SPIFFE implementation, not only SPIRE.